**Five building blocks on one competitive question**

One question about how three top competitors position their new AI features can draw on every part of Claude's agentic toolkit, according to Anthropic. Background comes from a Project holding uploaded research and instructions. Data arrives over Model Context Protocol connections to Google Drive and GitHub. The method of analysis comes from a competitive-analysis Skill. Industry data gathering and review of technical implementations go to subagents, a step that runs in Claude Code. Conversational prompts steer the result, for instance toward enterprise healthcare customers. This combination is the example research agent in the March 5, 2026 guide "Skills explained."